`config/mcp-proxy.yaml` needs a new route whenever your own MCP server goes behind the tunnel from the MCP tunnels quickstart for Claude Platform (research preview). A route maps a subdomain name to a server URL, as `echo: http://hello-mcp:9000` does for the sample. Before adding it, make the server available by adding it to `docker-compose.yaml` or by running it on the same Docker network. After adding it, restart the proxy:

```bash
docker compose restart mcp-proxy
```